**Three weak fits for programmatic tool calling and the reason for each**

Programmatic tool calling lets Claude invoke tools from code on the Claude API (code execution version `code_execution_20260120` or later), but three situations suit it poorly. Strictly sequential workflows, where each call depends on Claude reasoning over the prior result, still need the model round trip, and the script cannot skip it. A small number of calls with small responses may save less than the container and script overhead costs, especially on a conversation's first turn. Tools that require immediate user feedback between calls are the third poor match.